**Using Claude Code for work that isn't programming**

Rosa edits a cookbook stored as Markdown files and uses Claude Code to revise it. She wants replies in the tone and format of a copy editor. She wrote that wish into CLAUDE.md, her file of persistent project instructions, but she would also like to drop the instructions aimed at software work.

An output style fits better. It is a configuration that changes the instructions Claude Code gives Claude in order to set response behavior, tone, or format.

The two differ in what happens to the defaults. CLAUDE.md adds project context alongside Claude Code's default instructions. A custom output style adds its own instructions and can leave out the default software engineering instructions. Rosa can write a custom output style for the editor's voice and keep the cookbook's conventions in CLAUDE.md.